**How to resolve `tls handshake failed` in an MCP tunnel proxy**

This procedure applies to MCP tunnels on Claude Platform, which are in research preview. Inner TLS is the encrypted session from Anthropic to your tunnel proxy. If Anthropic rejects the certificate that the proxy presents during that handshake, the proxy's log shows `tls handshake failed`.

**Step 1. Rule out the layer below.** Tunnel failures are diagnosed in order, and the outbound connection to the tunnel edge comes before inner TLS. If the tunnel itself isn't connecting, read the logs of cloudflared, the outbound connector, first. The usual suspects there are a faulty `TUNNEL_TOKEN` (absent, expired or miscopied) and a firewall blocking the path to the edge.

**Step 2. Check the validity period.** Confirm that the proxy's server certificate has not passed its expiry date.

**Step 3. Check the name.** The certificate's Subject Alternative Name must match `*.<tunnel-domain>`, where `<tunnel-domain>` stands for the domain assigned to your tunnel. The tunnel detail page shows that domain.

**Step 4. Check the issuer.** The certificate authority (CA) that signed the server certificate has to be registered with Anthropic for this particular tunnel.

These three certificate checks are independent of each other. An unexpired certificate with the right wildcard name can still be rejected because its signing CA was never registered, and a certificate from a registered CA can still carry the wrong name. Go through all three, and consult the tunnel certificate requirements for the full validation rules.